When a generated limited partner (LP) statement and a fund's net asset value (NAV) pack show different figures, a tie-out needs a rule for which document is authoritative. One such rule treats the NAV pack as the truth and the generated statement as the item being tested. That is the position taken by `nav-tieout`, a skill in the statement-auditor agent plugin within Anthropic's GitHub repository anthropics/financial-services.